A host missing from `git.allowed_hostnames` (`CMA_GIT__ALLOWED_HOSTNAMES`) causes a self-hosted Claude Managed Agents server to answer a repository URL on that host with a `400`. The wording of the error can mislead: it says that the URL must be on `github.com`, and it does so even when the list contains other hosts. The list is what determines which Git hosts a session's repositories can be on, and its hostnames match exactly, with no wildcards and no coverage of subdomains.